Several states index their exemption salary thresholds every year, and several set tiered thresholds by employer size, according to Anthropic's employment-legal plugin. An exempt classification is therefore to be preceded by research: finding the federal and state thresholds now in force and the duties tests applicable to the role, citing primary sources, and confirming they are current. Claude gets this direction from the classification step of the plugin's `hiring-review` skill, in the claude-for-legal GitHub repository.